The aging-PO check is a step in the StockPilot weekly-report skill (Anthropic's anthropics/cwc-workshops repository) that applies to the weekly report only. For each open purchase order (PO), it compares the days since the order was placed with the supplier's `lead_time_days`. Any PO whose elapsed time is greater than the lead time is listed as aging, together with the supplier and the days overdue, so that ops can follow up.